Creating a second workspace inside the same Google Cloud project will not keep one group's Skills away from another group. An IAM role granted in that project applies across all of its workspaces, so the ability to read, use or manage Skills is not divided along workspace lines, even though each Skill belongs to a single workspace. Separate projects are what provide separate access. This is the sharing model for Agent Skills on Claude Models on Google Cloud (Anthropic managed).